Section 6.1.2 of the FDA Clinical Protocol Template in the anthropics/healthcare clinical-trial-protocol skill asks for any specific instructions to study participants about when or how to prepare and take their doses, including how delayed or missed doses should be handled. Writers also include any specific instructions or safety precautions for administration and, if appropriate, discuss the maximum hold time before administration once the product is thawed or mixed.